Summer is busy at a bike rental shop and winter is quiet, so its manager finds it unhelpful to set October against September. He wonders how often a report can run and what it can be measured against.

Two fields in the report spec cover this. The report spec is the saved definition that the report-builder skill in Anthropic's Small Business plugin writes for each report. Cadence, meaning how often the report runs, is one of one-off, weekly, monthly or quarterly. Comparison, meaning what the numbers are set against, is one of prior period, same period last year, target or none:

```
Cadence:      one-off | weekly | monthly | quarterly
Comparison:   <prior period | same period last year | target | none>
```

For the rental shop, a monthly cadence with same period last year puts this October beside last October.